A session that names no role of its own still runs as an IAM role in the Claude Managed Agents beta on Amazon Bedrock: the one recorded on its agent. A session that does name a different role runs as that one instead. The agent-level role cannot be skipped, because Amazon Bedrock requires it on a new agent. It goes in `execution_identity`, spelled `executionIdentity` in the Java and PHP SDKs and `ExecutionIdentity` in the C# and Go SDKs.